**We're porting a Go service that uses `NewToolRunner` over to Rust. What's the equivalent call in Anthropic's Rust SDK?**

There isn't one: the Rust SDK has no tool runner. The tool runner is a beta SDK helper that runs tools when Claude calls them, handles the request/response cycle, and manages conversation state. It ships in the Python, TypeScript, C#, Go, Java, PHP, and Ruby SDKs, and Rust is outside that list.

For the port, use the manual loop. Your Rust code takes on the jobs that the Go runner did for you: handling Claude's tool calls, returning the tool results, and managing the conversation. The manual loop is also the recommended approach in any language when you need human-in-the-loop approval, custom logging, or conditional execution.